**Q: Getting a 400 on Claude Sonnet 5 when I set a thinking token budget. Wrong number?**

The number is not the problem if your request uses manual extended thinking, where you set the budget yourself (`N` stands for the token count):

```text
thinking: {type: "enabled", budget_tokens: N}
```

Claude Sonnet 5 does not support this form and returns a 400 error for it. Manual extended thinking was deprecated on Claude Sonnet 4.6 and is removed on Claude Sonnet 5.

Use adaptive thinking with the effort parameter instead. Adaptive thinking is on by default on Claude Sonnet 5, so a request without a `thinking` field runs with it. Effort, which tunes intelligence against token spend, defaults to `high` and also accepts `max`, `xhigh`, `medium` and `low`.